Spotting a tool input that was cut off

With eager input streaming, where a Claude API tool sets `eager_input_streaming: True` so that its input arrives as it is generated, a response can end partway through a tool call. The Python SDK's parser is tolerant and hands back the portion it received as a partial object. To recognize this case, read the accumulated message from the stream and compare its `stop_reason` with `"max_tokens"`.

```python
with client.messages.stream(
    model="claude-opus-5-6", max_tokens=64000, tools=tools, messages=messages
) as stream:
    response = stream.get_final_message()
truncated = response.stop_reason == "max_tokens"
```